**Why does Backspace act differently in Claude Code on Windows than on my Mac? It's the same key, right?**

It's the same key, but Claude Code interprets the signal it receives according to the platform. Some terminals send Backspace as the control character `^H`. On Windows, Claude Code treats an incoming `^H` as Ctrl+Backspace, the shortcut that deletes the previous word. Two Windows setups are exempt from that reading: when the `TERM_PROGRAM` environment variable is `mintty`, and when `TERM` is `cygwin`. On macOS and Linux, Claude Code takes `^H` as an ordinary Backspace. A terminal that sends `^H` for the plain key can therefore remove a whole word per press on Windows, while the identical signal on your Mac is handled as a normal Backspace.